**Casebook: answers that differed from the reference and still passed**

An LLM judge is a model that decides whether a generated answer matches a reference answer. In the recorded run of the Claude Cookbook's "Retrieval augmented generation" guide (July 2, 2024), Claude 3.5 Sonnet judged answers written by Claude 3 Haiku. Four passing verdicts show what it tolerated when the substance matched.

*A different name.* The reference said that API rate limits can be viewed in the Rate Limits tab of Anthropic's Developer Console. The generated answer pointed to the same tab but wrote "Claude Console". The judge called this a minor difference in terminology.

*A small omission.* The reference gave June 27, 2024 as the release date of the Usage, Cost and Rate Limits tabs. The generated answer stated the date and what would be available (API usage, billing details and rate limits) without naming the tabs. Because the core meaning was unchanged, it passed.

*Added code.* On system prompts, the reference distinguished two APIs: the Messages API accepts the system prompt through the request's `system` parameter, while the Text Completions API expects it in the prompt text before the first `\n\nHuman:` turn. The generated answer described both methods and added code examples, which went beyond the reference without contradicting it.

*Added context.* For PDF documents, the reference explained that Claude can summarize an uploaded PDF, which helps a reader take in a long document without going through all of it. The generated answer also mentioned text analysis capabilities and the Claude Cookbooks, and the judge regarded these as supplementary details.

Each verdict turned on whether the essential information of the reference was conveyed, with extra material accepted so long as it did not conflict.